Sent is a plugin listed in the Claude marketplace, at claude.com/marketplace/plugins/sent. Its listing describes it as a way to send and manage messages with Sent across three channels: SMS, WhatsApp, and RCS. The description opens with the sentence "Send and manage SMS, WhatsApp, and RCS messages with Sent." Both sending and managing are named as functions, and they apply to all three message types.